Claude Code cloud sessions, which run Claude Code on cloud infrastructure, are counted against the usage limits of the user's plan. Their usage is added to everything else the user does in Claude and in Claude Code, so it draws on the same limits. The cloud VM, the virtual machine that hosts the session, carries no separate charge.